While preparing an envelope, a clinic office assistant sees a bracketed note near a student's draft letter and asks whether it should go to the client. It should not. The draft came from the `client-letter` skill in the legal-clinic plugin of Anthropic's anthropics/claude-for-legal repository, which marks its routine letters with this review label:

```
[AI-ASSISTED DRAFT — requires review per plugin config supervision step]
```

The label is a note to the student, not part of the letter body. The skill tells Claude to place it above the rendered template, or in a header the student deletes before sending, and never inside the letter content. The skill is blunt on this point: "If it ends up in the client-facing copy, the skill has failed."